**When the bundled Zoom connector has no token**

If the MCP connector bundled with the partner-built Zoom plugin has not been given a token, its requests go out without an Authorization header. The plugin's MCP error reference ties this situation to code `-32001` and the message `Access token is required`. To clear it, the environment variable below is exported first, and after that Claude Code is restarted or the plugin is re-enabled.

```bash
export ZOOM_MCP_ACCESS_TOKEN="your_zoom_user_oauth_access_token"
```